Pattern 23, "Formula's scope never stated", is one of the mental checks in verifier_patterns.md, a reference file of the math-olympiad plugin in the anthropics/claude-plugins-official repository. For every identity a candidate proof uses, the verifier asks whether it was proved for the general case or only for a special case that the author silently generalized. Running the check takes three steps: trace the identity back to where it was first introduced, note the standing assumptions that applied there, and confirm that those assumptions still hold at the point where the proof uses the identity.